An agent session on Claude Platform sometimes needs a document that is already in Anthropic's storage. One option is to place the file in the session's sandbox by mounting it there. Another is to send a `user.message` event that refers to the file by its `file_id`. Those are the two ways in which Managed Agents uses content uploaded through the Files API, which issues the `file_id` when the file is first stored.